Copying from a chat message, Ben typed his team's server address into Claude Code without any prefix, and the command complained about an invalid `owner/repo` value even though he never mentioned GitHub:

```bash
claude plugin marketplace add gitlab.example.com/team/plugins
```

`claude plugin marketplace add` registers a marketplace, a place Claude Code installs plugins from, and it works out the source type from the form of the argument. A bare host such as `gitlab.example.com/team/plugins` fails as an invalid `owner/repo` shorthand. The message tells him to add `https://` or use a local path.

Ben has one more thing to consider. An `https://` URL on a self-hosted git host without `.git` is fetched as a `marketplace.json`, so to clone the repository he appends `.git` too:

```bash
claude plugin marketplace add https://gitlab.example.com/team/plugins.git
```